Two identifiers line up a Claude workspace override with its organization-level entry in Anthropic's Rate Limits API samples. For the "Claude Opus 4.x" group, the organization entry has `id` `rlt_016qriyigbdebqkzhMujdHkX`, and the workspace entry repeats that string as `rate_limit_id`. Both also show `group.id` `rlg_01Kd5wMv8nSq2LcXy6tRfJ4b`. Besides `rate_limit_id` and `group`, the workspace-side object carries `workspace_id`, `models` and `limits`, and it is tagged `"type": "workspace_rate_limit"`.